Searching Meridian data from Claude is split across ten record types, each with its own tool: companies, deals, documents, document content, emails, interactions, meetings, notes, people and reports. Only three listed tools are not searches, namely get_report_data, list_filter_attributes and whoami. This mix of ten search tools and three non-search tools comes from the Meridian AI plugin in the Claude marketplace.